"Building effective human-agent teams" is an article Anthropic published on June 24, 2026, in its Perspectives category, with Claude Tag listed as the related product. It describes a change in how people work with AI. The earlier pattern was a "single-player" experience, in which one human worked with one agent to accomplish individual tasks. The newer pattern is "multiplayer," meaning that humans and agents work together as a team to achieve goals they share.